**Using `/status` to verify Claude Code managed settings**

`/status`, run inside Claude Code in a terminal, shows whether a deployed `managed-settings.json` file has taken effect. When the file applies, it is listed as a setting source:

```text
Setting sources: Enterprise managed settings (file)
```

Run this check on one machine first. If the line appears, continue the rollout to the remaining machines; if it doesn't, find out why the policy isn't in force.